**I keep seeing "sticky routing" mentioned around Claude refusals. Is that something my client has to track between messages?**

Sticky routing is part of server-side fallback on Claude Platform, not of the client-side approach. When the model that you requested declines and a fallback model answers, sticky routing is what makes the following turns stay with the model that answered. For instance, if Claude Opus 5.6 declines and server-side fallback gets a reply from `claude-opus-5-5`, sticky routing keeps the later turns on `claude-opus-5-5`.

The term that applies on the client is a different one: client-side fallback uses its fallback state for that job. Claude Haiku 5.5 has no server-side fallback, so with `fallbacks: "default"` its declined request stays declined.